**Q: My understanding is that bars only run sideways in a `/build-dashboard` chart if I explicitly ask for it. Is that how Anthropic's skill works?**

That is only one of two triggers. In the build-dashboard skill from the data plugin of Anthropic's knowledge-work-plugins repository, `createBarChart(canvasId, labels, data, options = {})` makes the chart horizontal when `options.horizontal` is set or when there are more than 8 labels:

```javascript
const isHorizontal = options.horizontal || labels.length > 8;
```

The orientation is applied through the Chart.js `indexAxis` option, which becomes `'y'` instead of `'x'`:

```javascript
indexAxis: isHorizontal ? 'y' : 'x',
```

A chart with 8 categories stays vertical unless `options.horizontal` is set, and one with 9 turns horizontal automatically. Passing `horizontal: false` does not keep a 9-label chart vertical, because the label check still evaluates to true.